**Logging an agent's steps without blank reasoning lines**

A readable trace of a Claude API agent labels each step as reasoning, tool call or message, and leaves out reasoning entries with nothing to show. Requesting `"display": "summarized"` in the `thinking` parameter gives thinking blocks text to print. In Python, one pass over the response's blocks does the labelling:

```python
for block in response.content:
    match block.type:
        case "text":
            print("message:", block.text)
        case "tool_use":
            print("tool call:", block.input)
        case "thinking" if block.thinking:
            print("reasoning:", block.thinking)
```

Empty entries are dropped by the `if block.thinking` guard, and the sorting is done by `block.type`.